A solutions consultant who maintains his team's demos is evaluating a Claude plugin and asks two questions: does it list anything for debugging, and does it list anything for working with snippets?

For Reprise, the Claude marketplace plugin for product tours and live sales demos, the tool names answer both. Among the tools prefixed `clone_`, four are debugging tools:

```
clone_debug_start
clone_debug_stop
clone_debug_errors
clone_debug_routes
```

Three more are snippet tools:

```
clone_snippet_read
clone_snippet_write
clone_snippet_compare_routes
```

He can recognize each group by its second word, `debug` or `snippet`. The word "routes" appears once in each group, in `clone_debug_routes` and `clone_snippet_compare_routes`, so those two names need care when he copies them into his notes. The Reprise listing gives these tools by name only.